**"Wait": a stored version held for its content scan**

To wait, for a Claude Enterprise plugin version, means being stored while the served version (the one members receive) stays unchanged until a content scan. With content scanning on, this might happen on an unpinned organization-owned plugin to a version saved in claude.ai or stored by a Git synchronization; if such a version does not wait, it is served at once. Member-owned plugins can have versions from those two origins wait in the same way. On a pinned plugin, a version saved in claude.ai can wait as well.